**Tracking a pull request's progress from a Slack channel**

To learn when CI completes, when a reviewer responds, and when the change merges, tell Claude which pull request to follow and which milestones to report. You can also ask to be tagged on failures:

```text
@Claude subscribe to PR #482 in acme/data-pipeline. When CI finishes or a review lands, post here, and tag me if anything failed.
```

Add "or it merges" to the list of milestones to hear about the merge too. Claude Tag handles the request as a subscription, which covers that one pull request.